Application code is unbilled evidence in a Claude API latency profile, and it alone holds the structural facts that logs leave out. Two parts deserve a close read: the code that builds requests and the agent loop. Together they show what each call sends and whether it is cached, how many calls one task makes and what happens between those calls, what the model writes (its thinking counts here), and what is on the user's screen during the wait.